A `prefix_diff.py` capture, the set of recorded Claude API requests that the script examines, yields more when it includes the compaction request of on-demand compaction (beta `compact-2026-09-04`). In that case the script checks the compaction request's `system` and `tools` against the conversation's. It compares the `system` and `tools` of the adopting request, the one that first places the `compaction` block at the front, against the compaction request. It also checks that the range dropped from the history is the messages the compaction request carried.